When a script saves many plugin archives from the Claude Enterprise Plugins API, each file should be named from the plugin ID plus the version ID. In Python that can be the pattern `f"{plugin_id}_{version_id}.zip"`. The file name that the server supplies cannot tell downloads apart reliably: it comes from the plugin's name and is not unique. That server-supplied name is the one in the response's `Content-Disposition` header.